**Agent Skills and run-tools in the Ruby SDK**

Agent Skills support was added to the Anthropic Ruby SDK in version 1.12.0, released 2025-10-16. About three weeks later, version 1.14.0 (2025-11-07) delivered a run-tools implementation. Each of the two was the only feature listed for its release. The Skills API was reported as generally available later on, in version 1.64.0 (2026-08-19).